A project lead booking people's time needs someone for the cloud account, someone for the Claude Console, and people for ongoing review. The cloud work goes to a cloud admin, whose run of a Console-provided setup file produces the Amazon S3 or Google Cloud Storage bucket, a key, and Anthropic's access. Connecting that bucket, attaching a key if there is one, and per-workspace activation fall to an Organization Admin. Afterward, the company's own reviewers handle Safety Cases. Together these are the roles for Enterprise Frontier Safeguards (EFS), in beta on Claude Platform.